**Fingerprint printing** in step 2 of a Claude Enterprise MCP tunnel cleanup has a defined list of targets: the install whose domain or ID you corrected, plus every install of the wrong tunnel, running or stopped. Print each certificate authority (CA) fingerprint using that install's own name. An install with a name other than `mcp-tunnel` takes its name in place of `mcp-tunnel` in steps and commands.